The file source, `{"type": "file", "file_id": ...}`, is how a Claude Messages API content block refers to something uploaded through the Files API. Its shape is identical for images and documents. What changes is the outer block's `type`: `"image"` for a picture such as a PNG, and `"document"` for a PDF or text document. In these Python blocks, `image_file` and `uploaded` are results of `client.files.upload`. The Files API is unavailable on Amazon Bedrock and Google Vertex AI.

```python
image_block = {"type": "image", "source": {"type": "file", "file_id": image_file.id}}
document_block = {"type": "document", "source": {"type": "file", "file_id": uploaded.id}}
```